Every attempt to enter a meeting from Sofia's React Native coaching app now comes back with a 401, and the logs mention the signature. She has been rereading her screen components without finding anything.

The fast decision tree in the Meeting SDK React Native preflight runbook, part of the Zoom plugin for Claude, maps symptoms to causes. Its entry for this one reads:

```
401/signature errors -> backend signature claims/time skew/app credentials mismatch.
```

The runbook describes the Meeting SDK signature/JWT as backend-generated, so the backend is where Sofia turns. She has three suspects. One is the set of claims that the backend puts into the signature. Another is time skew, a disagreement between clocks. The last is a mismatch in the Meeting SDK app credentials, the Client ID and Secret. She checks each of them.